**Q: Does all of Canopy's searching happen on the server? I figured that with DynamoDB behind it, the browser just asks the API.**

Not all of it. The Canopy build plan in Anthropic's archived riv2025-long-horizon-coding-agent-demo repository splits search between the two sides. Filtering runs on the server as DynamoDB queries against GSIs (global secondary indexes), and MiniSearch runs on the client to give an instant search experience.

For its calls to the backend, the plan specifies a fetch-based API client combined with React Query. React Query provides caching and optimistic updates, in which the interface shows a change before the server has confirmed it.